**Attach Bundle when the Bundle is already attached**

Attach Bundle, in the beta Claude Tag API, attaches a Bundle to a Slack channel or Slack workspace, and the attachment is represented by a Bundle Target. If the Bundle is already attached to the channel or workspace in the request, Attach Bundle returns the existing Bundle Target.

```http
POST /v1/organizations/claude_tag/bundles/{bundle_id}/targets
```